How was Claude Sonnet 5.6 evaluated for safety, and what did Anthropic decide about deploying it? A developer assessing `claude-sonnet-5-6` can find both subjects, the safety evaluations and the deployment decisions, written up in one document on anthropic.com. That document is called the system card, and it is offered as an additional resource next to the model's launch announcement.